`slack_channel_set_up_settings_conflict` is the status `409` channel setup error in the Claude Tag API (beta, Claude Enterprise organizations only). It means that another change overlapped the setup request. The request stored no setting, apart from the reply mode exception. Since the overlapping change might have removed or replaced the Slack channel, the ID returned in `error.details.slack_channel_id` shouldn't be relied on. If the setup is still needed, send the setup request again.